**Must I keep my own table of when a Claude Managed Agents agent was revised, or can the Ruby SDK tell me?**

The SDK can list it. Each update that changes an agent creates a new version, and `client.beta.agents.versions.list` takes the agent's ID and returns those versions. Chain `auto_paging_each` to walk through all pages of results without handling the paging yourself:

```ruby
client.beta.agents.versions.list(agent.id).auto_paging_each do |version|
  puts "Version #{version.version}: #{version.updated_at.iso8601}"
end
```

Every item yielded to the block has a `version` field with the version number and an `updated_at` field with the update time. Calling `iso8601` on `updated_at` formats that time, so the loop prints one line per version.